Mei, a finance analyst at a software firm, wants to see which API response from Claude triggered each expensive run of shell commands in Claude Code. She has both tool events and API events in her OpenTelemetry backend but no obvious column linking them.

On Claude Code v2.1.310 or later, the `claude_code.tool_result` event includes a `request_id`. It names the API response that contained the tool call, or that contained the Code Mode code which made the call. Mei can join tool results on that value to the response's API events, such as `claude_code.api_request`, which records estimated cost.

Her join should tolerate gaps. The attribute is missing when that response had no request ID, and also when no API response contained the call or its code.